**Q: Our Slack workspace has instructions for Claude, yet they're missing from the channel's `settings` in the API response. Bug?**

That's expected. In the Claude Tag API (beta, Claude Enterprise organizations only), a channel's `settings` object contains just the values stored on that channel and omits anything inherited. The workspace's instructions still count, because a channel's instructions add to its workspace's; they simply appear on the workspace object. Next to `settings`, the `sources` object names the level that each stored value comes from. Channel and workspace objects share the same six `settings` fields: `enabled`, `instructions`, `model`, `environment_id`, `guest_policy`, and `reply_mode`. Don't treat a channel's `settings` as the complete picture of what applies there.